**`Ctrl+O` and the Code row in Code Mode**

`Ctrl+O` opens Claude Code's transcript viewer, where each piece of JavaScript that Claude wrote in Code Mode appears as a collapsed **Code** row. Expand a row to read the code behind the tool calls, and press `Ctrl+O` again to go back to the conversation. Code Mode is experimental and off by default. For a first test, open a project you know and send a task with many tool calls:

```text
Read every Markdown file in this project and list the links that point to local files that don't exist.
```